# How to Form a `file_upload` Input for the Claude Browser Toolset

The `file_upload` tool, part of the browser toolset in the Claude Messages API, sets the value of a file-input element to one or more files. Its arguments follow the `BrowserFileUploadInput` shape.

**1. Obtain a reference to the file input.** The `target` must be an element reference, a `BrowserRefTarget`. It has `type: "ref"` and a `ref` string, for example "ref_7", taken from an earlier `read_page` or `find` result.

**2. Check that the reference is still valid.** A reference belongs only to the tab that produced it. Navigation or a major re-render makes it stale.

**3. Name the files.** At least one of two arrays is required, and any array that is supplied needs at least one item.

- `paths` lists file paths on the browser executor's filesystem.
- `document_ids` lists references to files that the harness has staged. It exists for deployments in which the browser executor cannot read the caller's filesystem.

**4. Pick the tab if needed.** The `tab_id` field is optional, and leaving it out directs the action to the active tab.

An input that uses a path (the path shown is illustrative):

```json
{
  "target": { "type": "ref", "ref": "ref_7" },
  "paths": ["/tmp/photo.png"]
}
```

Configuration is a separate matter from input. The API defines `BrowserFileUploadConfig` to hold config overrides for `file_upload`, in the same way that `BrowserCloseTabConfig` holds them for `close_tab` and `BrowserDoubleClickConfig` holds them for `double_click`.